**Does Claude Code only have light and dark modes? I'm colorblind and wondered if there's something better.**

There are seven built-in values for the `theme` setting, and two are made for your situation:

- `"dark-daltonized"` and `"light-daltonized"` are the dark and light themes with colorblind-friendly colors.
- `"dark"` and `"light"` are the standard pair.
- `"dark-ansi"` and `"light-ansi"` draw solely on your terminal's ANSI color palette.
- `"auto"` follows the terminal's background, light or dark.

To pick one, open `/config` and change **Theme**, or write the value into any Claude Code settings file:

```json
{
  "theme": "dark-daltonized"
}
```